Marisol runs a small catering business and asks Claude quick questions all day, from scaling a recipe to wording a reply to a client. Each time, she unlocks her iPhone, swipes past three screens of apps and hunts for the icon, often with flour on one hand.

Claude for iOS, the Claude app on iOS, can be placed in three spots that shorten this trip: the Lock Screen, the Control Center and the Action button. These features are available on iOS 18 and above, so Marisol should check her iOS version first. Each spot has its own setup. The Lock Screen is edited through Customize Wallpaper, the Control Center through its "Add a Control" option, and the Action button through the "Action Button" settings in the Settings app. In each place she adds the item named "Open Claude."